Priya manages a small catering business. On the train to work she thinks of a supplier comparison she wants done, but she usually emails herself a reminder and waits until she reaches her office computer. Claude Cowork removes that step, because a task can begin on one device and be picked up on another. Priya can describe the comparison in the Claude mobile app during her commute, then open the same conversation at her desk to finish it. This works because her conversations and files are stored in her Claude account rather than on one device, so they appear in a browser, in Claude Desktop, and in the mobile app. She needs a plan that includes Cowork: Pro, Max, Ultra, Team, or Enterprise.